Parking an agent or environment "just for now" is not something the archive action in Claude Managed Agents can offer. Once the action is taken, it cannot be undone, and sessions created afterward are unable to reference that agent or environment. Sessions follow the same one-way rule, turning read-only without any route back. Anything that future sessions still need to reference should therefore be kept unarchived.